File recovery after a rollback to release 0.16.x or earlier is possible for self-hosted Claude Managed Agents only on Docker Compose. Those releases start sandboxes without mounting session volumes, the on-disk storage for each session's files. As a result, `/workspace` no longer contains what the session had before the rollback. The volumes themselves are still on disk, so recovery means copying the files out of them.